An in-house employment lawyer at a restaurant group asks whether the company owes overtime to a group of shift leads. She wants the rule, and she also wants to know what she could do about it that afternoon. The `/wage-hour-qa` skill in the employment-legal plugin, part of Anthropic's claude-for-legal repository on GitHub, addresses that second need by telling Claude to close every answer with a next-steps decision tree, a short set of branching options for action. Its format follows the `## Outputs` section of CLAUDE.md, the plugin configuration stored at `~/.claude/plugins/config/claude-for-legal/employment-legal/CLAUDE.md`. The skill divides the work in one line: "The tree is the output; the lawyer picks." Claude lays out the options and does not select one. That fits the plugin's rule that a lawyer reviews, verifies and decides.